**Where do I import the file policy from in TypeScript, and how do I wire it up?**

*I want my Claude browser agent to upload files, and I can't work out the options object.*

In the Anthropic TypeScript SDK's browser toolset (beta), the class is `BetaNodeFilePolicy`, and its import path ends in `/node`. With a driver class `MyBrowser` that implements `file_upload`:

```typescript
import { BetaNodeFilePolicy } from "@anthropic-ai/sdk/helpers/beta/toolsets/node";

const browser = new MyBrowser(backend, {
  configs: { file_upload: { enabled: true } },
  confirm: makeConfirm(),
  urlPolicy,
  filePolicy: new BetaNodeFilePolicy({
    uploadRoots: ["/task/uploads"],
    downloadDir: "/task/downloads",
    exposeDownloadPaths: false
  })
});
```

`makeConfirm()` is a function you write that returns the approval callable, which `file_upload` requires. `urlPolicy` is your function for checking `navigate` URLs. `uploadRoots` should hold one directory with only the task's files.